# The skill registry in an MCP host

SEP-2640, the Skills Extension proposal for the Model Context Protocol (MCP), was created on 2026-04-23 and has Final status. It describes how servers offer Agent Skills, directories containing at least a `SKILL.md` file of workflow instructions, as MCP resources. Its Implementation Guidelines are recommendations for interoperability and sit outside the normative specification. They include an illustrative sketch of a host, the application that runs the model and connects to servers. Hosts may organize tools, naming and routing differently. The sketch aims for a skill served over MCP to be loaded and read by the same mechanics as one on disk, while still being tagged with its origin.

The sketch starts with a single internal registry, assembled at startup and again when connections change. Two kinds of origin feed it: skill directories on the filesystem, and the `skills/list` results of every connected server that declares the `io.modelcontextprotocol/skills` extension. Only the listing is consulted. The host MUST NOT fetch `SKILL.md` or any supporting file while assembling the registry, since each entry's `frontmatter` already holds what is needed.

An entry stores the skill's `name` and `description`, taken from that `frontmatter`, and an origin. For a filesystem skill the origin is the local directory; for an MCP skill it is the server identity plus the `SKILL.md` resource URI.

Two audiences see the result. The model's context receives the `name` and `description` of every enabled skill, filesystem and MCP entries mixed together, along with each skill's identity: the host's label for the server and the `SKILL.md` URI. The name and description explain a skill's purpose, and the identity is what the model passes to load it. Users get the same merged list in the host's UI, where each skill can be enabled or disabled and provenance shows which server supplied it.